Several failures in the beta flow for signing up with Claude from a connector go back to Claude's `redirect_uri`, but some callbacks must land on an error page that your own site hosts. That exception covers a callback from the sign-in step that you can't match or verify. Concretely, it applies when the `iss` value is absent or incorrect, or when the returned `state` corresponds to no saved Claude authorization request and to no flow begun by your product.